# Questions accountants ask about Intuit QuickBooks in Claude

**Can I use the Intuit QuickBooks plugin for client work?**
Yes. Accountants can use it for routine jobs like categorizing transactions and reconciling statements. The plugin is available in the United States on web and desktop for all Claude plans, and some features depend on the QuickBooks plan. A firm on a Team or Enterprise plan needs an Owner or Primary Owner to add the plugin and connector first.

**Does the same plugin cover Intuit Accountant Suite?**
Intuit Accountant Suite has a separate plugin, in beta in the United States. Search for "Intuit Accountant Suite" at claude.ai/plugins to add it.

**How does Claude know which company to work in?**
You choose it while connecting, which takes place the first time you use the Intuit QuickBooks plugin. You sign in with your Intuit account, choose the company, and select the permissions to grant. Anyone new to QuickBooks can ask Claude for help creating an account.

**What if I can't sign in or connect?**
Verify that the Intuit account has access to the QuickBooks company, then disconnect QuickBooks in Claude and connect again. When the problem is that Claude keeps asking you to reconnect, disconnect, wait a moment, and reconnect once.

**Will Claude change the books without asking me?**
It can if you select "Always allow" or "Allow for all scheduled runs," or if you use Auto or Skip mode. "Always allow" appears even for actions that send or delete items. Owners and Primary Owners on Team and Enterprise plans can limit "Always allow."